Claude Desktop restarts whenever a user enters or exits an organization whose settings come from the Enterprise Admin Console. An exit has two further effects: the user has to sign in to Claude once more, and the in-app sign-in to that organization's inference provider is ended. A user who wants to leave does so from the account menu, by selecting another organization there or by choosing **Log out**.